**What tools are for in the Claude Messages API**

Tools, defined in the `tools` parameter of the Claude Messages API (`POST /v1/messages`), serve two purposes. The first is workflows that involve running client-side tools and functions, such as a `get_stock_price` function in your application. The second is more general: tools can be used whenever you want the model to produce output in a particular JSON structure. A tool's `input_schema` sets the shape of the `input` that the model writes in its `tool_use` content blocks.